At most 25 work items are drained from the queue in one poll → ack loop of the Cloudflare Worker sandbox demo in anthropics/claude-quickstarts, and the loop stops sooner if the queue empties. Items with the wrong environment or a wrongly shaped ID are passed over. Before any polling begins, a request has to be a POST, fit within a 1 MiB body cap and pass a signature check. All of this logic lives in the Worker file, `src/index.ts`.